Catch-up is the production loop that collects Compliance API Activity Feed activities recorded since the last poll. In pseudocode:

```text
cursor = stored_cursor
loop:
  page = GET /v1/compliance/activities?before_id={cursor}&limit=5000
  store(page.data)
  if page.first_id is not null:
    cursor = page.first_id
  if not page.has_more: break
persist(cursor)
```

Two response fields steer it. `first_id` advances the cursor, provided it is not null, and `has_more` ends the loop when it is false. The cursor is persisted only after the loop has ended.